You don't have to write a project's first CLAUDE.md from a blank page. Claude Code can examine the codebase and draft one that records how to build, how to test and which conventions the project follows, leaving you to add what analysis can't reveal. An existing CLAUDE.md is safe from replacement, because in that case you get suggested improvements. The command that does this is `/init`.